`CLAUDE_CODE_DISABLE_MTLS_RELOAD_ON_STALE_CONNECTION`, set to `1`, turns off the re-read of mTLS (mutual TLS) client certificate and key files that Claude Code otherwise performs when an API request fails with a connection-level error. With the reload off, rotated files are picked up only when Claude Code next applies settings or at the next startup.

```bash
export CLAUDE_CODE_DISABLE_MTLS_RELOAD_ON_STALE_CONNECTION=1
```